A furniture retailer wants clickable dots over lamps and sofas in room photos, stored as fractions of the picture. The developer divides Claude's pixel answers by the uploaded photo's size, and the dots miss on large photos.

Claude's coordinates refer to the resized image it processed, so the correct divisors are the resized width and height. Recover them by passing the uploaded dimensions to this Python `resized_size` helper, then divide x and y to get values in [0, 1]. Keep asking Claude for pixel coordinates, since it does not work well with normalized ones.

```python
import math

def resized_size(width, height, max_edge=1568, max_tokens=1568):
    def fits(w, h):
        return (
            math.ceil(w / 28) * 28 <= max_edge
            and math.ceil(h / 28) * 28 <= max_edge
            and math.ceil(w / 28) * math.ceil(h / 28) <= max_tokens
        )

    if fits(width, height):
        return (width, height)
    if height > width:
        resized_h, resized_w = resized_size(height, width, max_edge, max_tokens)
        return (resized_w, resized_h)
    aspect_ratio = width / height
    lo, hi = 1, width
    while lo + 1 < hi:
        mid = (lo + hi) // 2
        if fits(mid, max(round(mid / aspect_ratio), 1)):
            lo = mid
        else:
            hi = mid
    return (lo, max(round(lo / aspect_ratio), 1))

resized_w, resized_h = resized_size(original_width, original_height)
rel_x, rel_y = x / resized_w, y / resized_h
```

The defaults suit standard-tier models. High-resolution-tier models need `max_edge=2576` and `max_tokens=4784`.